**Porting a Claude client from Python to Java. `response.usage.cache_read_input_tokens` obviously won't compile. What's it called there, and in the other SDKs?**

Java exposes the value through method calls: `.usage().cacheReadInputTokens()`. It is the same number in every Claude SDK, the count of prompt tokens served from the prompt cache on that request, and only the spelling varies:

| SDK language | Access |
|---|---|
| Java | `.usage().cacheReadInputTokens()` |
| Go, C# | `resp.Usage.CacheReadInputTokens` |
| PHP | `$message->usage->cacheReadInputTokens` |
| Python, TypeScript, Ruby, Rust | `response.usage.cache_read_input_tokens` |

Your existing Python expression would carry over unchanged to TypeScript, Ruby or Rust. PHP and Java use camel case with a lowercase first letter, while Go and C# capitalize both `Usage` and `CacheReadInputTokens`.